**We use Anthropic-managed git with the self-hosted Agent Proxy. One script passes its own GitHub token. Does Anthropic see that token, and is it used?**

The answer depends on where the script puts it. With Anthropic-managed git, the git access claude.ai sets up for a Claude Code session, the proxy relays GitHub traffic to Anthropic. Anthropic receives each relayed request with its cookies, the tokens in its query string, and its body, and also receives GitHub's response.

The proxy removes `Authorization`, `Proxy-Authorization`, and any headers you strip. A token sent to GitHub in `Authorization` therefore isn't used. A token that your script places in a relayed request's query string or body does reach Anthropic.